**Performance attribution in the client-review skill**

Performance attribution is part of the Portfolio Performance step of the `client-review` skill, which sits in the meeting-prep-agent plugin of Anthropic's anthropics/financial-services repository. It explains where returns came from. The skill asks which asset classes or positions drove returns, calls for the top 3 contributors and the top 3 detractors, and checks whether any single position had an outsized impact.